**Reasoning first, verdict second**

When Claude acts as the grader of an eval, its reply can be organized in two ordered parts: an analysis of how the answer measures up to the rubric (the criteria for a right answer), then a one-word verdict. The verdict has just two allowed values, 'correct' and 'incorrect'. "Building evals", a Claude Cookbook recipe from March 3, 2024, asks for this layout in its grader prompt, placing the analysis inside `<thinking></thinking>` tags and the verdict inside `<correctness></correctness>` tags.